**What a repository of resource files cannot rebuild**

A repository can describe Claude Managed Agents resources as files and still leave three things undefined: sessions, uploaded files and credentials. All three fall outside `ant apply`, the sync command of the Anthropic CLI (2.18.0 or later). Vaults show where the line runs. Applying a vault file gets you the container and keeps its name current, and the command neither looks at nor compares the secrets stored in it. Fill the vault as a separate step, either through an SDK or with `ant beta:vaults:credentials create`.